**I have a model alias in a config file and want its limits. Must I resolve it to a full model ID first?**

You can pass it as is. The organization endpoint of the Rate Limits API (`/v1/organizations/rate_limits`, Admin API credentials required) takes a `model` query parameter that accepts any model ID or alias and returns just the entry containing that model. In the Python SDK:

```python
import anthropic

client = anthropic.Anthropic()

rate_limits = client.organization.rate_limits.list(model="claude-opus-5-6")
for entry in rate_limits:
    for limit in entry.limits:
        print(f"{limit.type}: {limit.value}")
```

Two cautions apply. A string that matches no group produces a 404 error. Also, `model` is an organization-level filter only, and the workspace endpoint, `/v1/organizations/workspaces/{workspace_id}/rate_limits`, doesn't accept it.